**I've used the Compliance API's role permissions call to see what a role allows. I figured it would also show when permissions were added and who got assigned the role. Where's that history?**

History is in the Activity Feed. List Compliance Role Permissions answers a narrower question: which permissions are granted to a role right now.

For past role assignments and permission changes in a Claude Enterprise organization, query the Compliance API's Activity Feed for the role-based access control (RBAC) activity types. Two examples are `rbac_role_assigned` and `rbac_role_permission_added`. An audit that needs both views takes the current permissions from List Compliance Role Permissions and the record of changes from those activity types.